**An unset behavior field in the preserved-thinking check**

The behavior field of the Claude API's preserved-thinking check takes `drop_block` or `error` and decides what happens when a replayed thinking block no longer matches its history. Leaving it unset can produce no error at all: no dropped blocks and no 400. The exception is where the check is enforced by default, namely the 5.6 models, Claude Fable 5.2, Claude Mythos 5.2 and, on the Claude API, Vertex and Foundry, Claude Mythos 5.1. On those, a request that sends the check's header alone still gets the 400.